**Our shared config uses DISABLE_GROWTHBOOK=1 to stop Claude Code from fetching feature flags. Is that still the right name?**

It still works, but it has been superseded. `DISABLE_GROWTHBOOK=1` turns off feature-flag fetching in Claude Code v2.1.124 or later. The newer name is `CLAUDE_CODE_DISABLE_FEATURE_FLAGS`, and it requires v2.1.319 or later.

Which one to write depends on the oldest Claude Code version that reads your configuration. If every machine runs v2.1.319 or later, use `CLAUDE_CODE_DISABLE_FEATURE_FLAGS`. If any machine on v2.1.318 or earlier reads the same configuration, stay with `DISABLE_GROWTHBOOK`, since those versions fall below the newer variable's minimum while the older name continues to be honored.